`determination` and `policy_categories` are the fields that report a violation in a Safety Case response under Enterprise Frontier Safeguards (EFS) on Amazon Bedrock. A Safety Case lists transcripts that automated review flagged as possible misuse. For a violation, `determination` is set to `violation`, and `policy_categories` holds the categories copied from the Case that the reviewer confirmed, up to four. When none of them fits, the category is `other`.